**What exactly gets upgraded in an Anthropic "SDK major-version upgrade"?**

*Junior dev. My lead told me to read the major-version upgrade guide, and I nodded. Is it about our account, our prompts, or something else?*

It is about the SDK package itself, the client library that your project installs to call the Claude API. A major-version upgrade guide applies when that package crosses a major version, which is the first number in its version. The Anthropic Python SDK going from 0.x to 1.x is an example.

For that Python upgrade, the guide is at `https://github.com/anthropics/anthropic-sdk-python/blob/main/MIGRATION.md`. It covers each breaking change with before/after code, the new minimum Python version and the upgrade command, and it is the authoritative change list for the upgrade.